**Is there a Claude plugin that lets it see my whole medical history over the years?**

Yes. Health Data Avatar, abbreviated HDA, is a plugin listed in the Claude marketplace for that purpose. It connects Claude to a user's complete longitudinal health history, meaning the record as it builds up over time. The listing carries the tagline "Your complete health history structured for Claude." It also says the aim of the connection is to "ensure every important detail is finally visible." The page for Health Data Avatar (HDA) on claude.com includes an "Add to Claude" link.